Cleaning up a prompt can make a previously failing, cheaper model-and-effort combination viable, so a failure recorded under the old prompt should not rule it out. A developer trimming the cost of a Claude app with an eval therefore tries one nearby option once prompt work ends: drop effort by a single notch on the same model, or keep the effort that just passed and go one model tier lower. This single check is known as the down-left re-probe, Step 4 of the search.